**Q: Quick check on the Zoom Meeting SDK for Windows: when onFailedToStartQuery comes in with bTimeout set to false, that's a declined request and not a timeout, yes?**

Yes, that's how to read it. `onFailedToStartQuery(bool bTimeout)` is a callback on `IMeetingAICompanionQueryHelperEvent` that fires when AI Query, the AI Companion feature for asking questions about meeting content, fails to start. Its one argument separates two causes: true means the request timed out, and false means the request was declined. An override branches on the flag:

```cpp
void onFailedToStartQuery(bool bTimeout) override {
    if (bTimeout) {
        // Request timed out
    } else {
        // Request declined
    }
}
```